The Contract Reasoning skill of Anthropic's Claude for Healthcare plugin stores its state, meaning its database and observations log, at `~/.claude/data/healthcare/documents/`. This location is machine-global, so learned knowledge carries across projects, and it persists across plugin upgrades. Setting `$CLAUDE_HEALTHCARE_DATA` overrides the parent directory, and the server appends `/documents` to it. The skill's local server creates and writes to the location itself, so no sandbox allowlisting is needed.